**Why a local session transcript is missing or lasts only 30 days**

Thirty-day storage of transcripts from users' machines, with capture limited to Claude Code and Cowork sessions, is the behavior for organizations that have HIPAA readiness enabled. A session that never appears may have another explanation: local sessions with zero data retention (ZDR) in effect are left out of capture. Both rules describe how Anthropic's Compliance API handles local sessions.